**Avoiding a second embedding call for a repeated question**

Searching twice with the same text triggers only one VoyageAI embedding request in the Python vector store from the Claude Cookbook's "Text to SQL with Claude" guide of September 23, 2024. The first search embeds the query, remembers the vector and saves the database. A later search with identical text reuses the remembered vector. The `VectorDB` class keeps these vectors in an attribute called `query_cache`.

```python
vectordb = VectorDB()
question = "What is the average salary of employees in each department?"
vectordb.search(question)  # embeds the query, caches it and saves, if it is new
vectordb.search(question)  # reuses the cached embedding
```